**Custom connector** is the Claude Tag entry for connecting Google with a service account. An admin opens **Organization settings > Claude Tag > Claude's connectors**, clicks **Add**, selects it, and enters a name such as `Google Workspace`. The credential type is **GCP access token (with Service Account Key)**, the JSON key file from Google Cloud Console goes in **GCP service account key (JSON)**, and **Allowed websites** is `*.googleapis.com`. Clicking **Connect** saves it. That wildcard covers Cloud Storage, so signed URLs and downloads of large Go modules can fail in channels where the connector is on. Listing the needed Google API hosts instead is advised when Claude doesn't need Cloud Storage through it.